The `tools`, `system` and `messages.content` arrays all hold content that Claude prompt caching can store. Tool definitions in `tools` qualify, as do content blocks in `system`. Within `messages.content`, text blocks and tool use or tool result blocks are cacheable in user and assistant turns alike, while images and documents are cacheable in user turns. Each can be cached automatically or marked with `cache_control`. An empty text block is an exception and cannot be cached.